**Q: Some of our Claude Code skills run shell commands the moment they load. Is there a hook that gets in before those?**

Yes, `PreSkillShellCommand`. It runs before an injected command, meaning a shell command that runs while a skill, or a command such as `/security-review`, is loading. In a skill's file, injected commands appear in one of two forms. One is inline:

```
!`<command>`
```

The other is a fenced block that opens with three backticks followed by `!`.

`PreToolUse` hooks don't fire for these commands, so this is the event to use for logging or blocking them. It requires Claude Code v2.1.332 or later; earlier versions run injected commands without calling the hook.